**Our staff applied the Claude Desktop configuration themselves on their own machines. I want to add preset SSH servers now. Can I just drop `sshConfigs` into a Claude Desktop profile?**

Don't do that on those devices. If you put `sshConfigs` in Claude Desktop's own profile, registry policy or Linux file, the app stops reading the configuration that the users applied. Where users applied the configuration locally, add `sshConfigs` to Claude Code's managed settings instead, and the connections appear in the Claude Desktop environment picker. Two cautions come with that location. One invalid entry makes Claude Code drop the whole `sshConfigs` key from that file or policy with no message in the app. New Claude Code managed settings can also replace Claude Desktop's policy, including the sandbox.